**Design note: keeping Claude Code plugin files inside their boundary**

Claude Code loads a plugin's components only when it can place them inside a boundary. The check on declared paths has tightened over time. Until v2.1.251, a `commands` path in a marketplace entry loaded even if it pointed outside the plugin directory. Until v2.1.257, the check on declared paths read the spelling alone and ignored symlink destinations.

A marketplace plugin's own files are checked too. When Claude Code can't confirm that such a file is inside the plugin, or inside its marketplace when the plugin belongs to a local marketplace, it skips the file and prints the full path under a component name:

| File | Reported as |
| :- | :- |
| `hooks/hooks.json` | `hooks` |
| `monitors/monitors.json` | `monitors` |
| `SKILL.md` at the plugin root | `skills` |

A hooks file that resolves into a dotfiles folder, for instance, produces:

```text
hooks path escapes plugin directory: /home/user/my-marketplace/my-plugin/hooks/hooks.json — it resolves to /home/user/dotfiles/hooks.json, outside the plugin directory and its marketplace directory
```

Two practical consequences follow. First, permissions matter, since a path that couldn't be confirmed is dropped as well. A message ending in `EACCES` calls for restoring your execute permission on every directory leading to the file or folder. Inspect the directories above the path, then trace each symlink and inspect the directories on the way to its target.

Second, sharing has a supported route. Plugins in the same marketplace share files through a symlink placed inside the plugin directory that follows the marketplace symlink rules, not through a declared path that points outside the plugin.